An elicitation or sampling payload deserves the same scrutiny whether a Model Context Protocol (MCP) server sends it as a standard request or delivers it as part of an asynchronous task. SEP-2663, created on 2026-04-27, makes equal treatment a MUST for hosts and denies tasks any status as a more trusted channel. In the Tasks extension, such payloads travel from server to client and onward to the user or model in the task's `inputRequests` field.